Fixed-name IAM roles, such as `anthropic-efs-ingest`, come from an earlier setup file for Enterprise Frontier Safeguards (beta) customer-owned storage on Amazon S3. If a setup with these roles has passed **Test setup** in the Claude Console, change neither the setup nor its storage destination. In particular, keep the newer file that creates seven roles out of that setup's Terraform folder. Applying it there deletes the fixed-name roles, and Anthropic can then no longer reach the bucket.